**How to prepare a disclosure for `/ip-legal:invention-intake`**

The invention-intake skill in the ip-legal plugin of Anthropic's claude-for-legal repository runs a first-pass screen on invention disclosures. A user can paste or upload a disclosure, and the skill has Claude read it. With nothing supplied, Claude is told to ask seven questions in a single batch, not one at a time. Have answers ready for each:

1. What the invention is, in plain language: what it does, what makes it work, and the key idea.
2. What problem it solves.
3. How it differs from what existed before.
4. Who invented it, with names and a rough conception date.
5. Whether it has been publicly disclosed, and if so when and where.
6. Whether it is in use or planned.
7. What technology area it belongs to.

Check the fifth answer against the skill's full list. It asks whether the invention was published, sold, offered for sale, demonstrated at a conference, shown to a customer under an NDA (non-disclosure agreement), posted to a public repo, written up in a paper, or included in a product release note.

Be specific in every answer. The skill tells Claude to wait for answers and not to go ahead on a half-disclosure, on the grounds that a screen of "a new machine learning thing that helps users" is worse than no screen.

If the company uses a formal invention disclosure form (IDF), from an IPMS or a template, submit it. The skill directs Claude to pull the fields from the form and ask only for what is missing.